Product-embedding is the strictest deployment context in the `legal-builder-hub` plugin's `cold-start-interview` skill, for skills built into a product or service shipped to others. Its `licenses:` seed matches Personal (`MIT`, `Apache-2.0`, `BSD-2-Clause`, `BSD-3-Clause`, `ISC`, `CC0-1.0`), and the skill adds this comment at the top of `allowlist.yaml`:

```yaml
## License review required before shipping — anything not on this list needs legal sign-off.
```

Strong copyleft (GPL, AGPL) is left out on purpose, because it creates obligations that need legal review before shipping. Adding it takes a deliberate edit.